**Q: I assume the counter-notice goes to the same DMCA agent at the platform that got the original takedown. Is that how the ip-legal takedown skill addresses it, and what does the letter look like?**

That's correct. The takedown skill in Anthropic's claude-for-legal ip-legal plugin addresses the counter-notice to the service provider's designated DMCA agent, the same agent that received the original takedown. The document opens with the subscriber's address block and the date, followed by that recipient line. A subject line reads "Re: Counter-Notification pursuant to 17 U.S.C. §512(g)". The body sets out the four statutory elements of §512(g)(3), numbered or clearly set apart, and the letter ends with a signature line.